# What `structuredContent` may hold in the Model Context Protocol after SEP-2106

A Model Context Protocol (MCP) tool result can carry a field called `structuredContent`, and the tool's `outputSchema` describes the shape that this field must follow. SEP-2106, a Standards Track proposal created 2026-01-06 and now Final, widened the field's TypeScript type:

```typescript
// before SEP-2106: object only
structuredContent?: { [key: string]: unknown };

// under SEP-2106
structuredContent?: unknown;
```

With the wider type, any valid JSON value is acceptable as long as it conforms to the tool's `outputSchema`. That covers three groups:

- objects, such as `{ "key": "value" }`
- arrays, such as `[1, 2, 3]` or `[{ "id": "abc" }, { "id": "xyz" }]`
- primitives, such as `"string"`, `42`, `true` or `null`

One obligation comes with it. Clients written before the proposal may reject a value that is not an object, so a server that uses array or primitive `structuredContent` MUST also emit a `TextContent` block containing the serialized JSON.

The authors could have added arrays and stopped there. They judged that incomplete, because the root cause was the artificial restriction of schema types to `type: "object"`. Permitting any valid JSON Schema unlocks the full power of JSON Schema 2020-12, makes good on the specification's claim of JSON Schema support, and replaces piecemeal fixes with one consistent approach.

SEP-2106 also asked for three edits to the MCP tools specification: remove the statement that `structuredContent` is "returned as a JSON object", clarify that it can be any JSON value conforming to `outputSchema`, and add examples that show array responses. The proposal is preserved as a historical record of the accepted design, and the current MCP specification holds the authoritative requirements.